An IT help desk lead keeps getting tickets from colleagues who can't remember whether they set up a second sign-in step on their Claude account or later took it off. She has been piecing the history together from old chat messages.

The Claude Compliance API activity feed has two activity types for this. `two_step_verification_method_added` records that a two-step verification method was added to a user's account, and `two_step_verification_method_removed` records that one was removed. She can ask for both at once:

```http
GET /v1/compliance/activities?activity_types[]=two_step_verification_method_added&activity_types[]=two_step_verification_method_removed
```

Both types require the same three fields: `method_id`, a tagged ID such as "tsvm_..."; `method_type`, the kind of method; and `user_id`, a tagged ID such as "user_01HX...". Grouping by `user_id` gives each colleague's history, and `method_id` says which method an addition or removal concerned.